A pharmacy-shelf planner is a desktop program, and the TypeScript developer automating it wants a counter of how often each action runs. He overrides `execute` on his driver, then reaches for `string` and `any` because he can't find the right parameter types.

The Claude TypeScript SDK has them. On the beta class `BetaAbstractComputerToolset20260801`, which serves the computer use tool, an `execute` override types `name` as `BetaComputerMemberName` and `input` as `BetaComputerMemberInput`. Both are imported from `@anthropic-ai/sdk/resources/beta`:

```typescript
import type {
  BetaComputerMemberInput,
  BetaComputerMemberName
} from "@anthropic-ai/sdk/resources/beta";
```

The base class itself comes from another path, `@anthropic-ai/sdk/helpers/beta/toolsets`.

The override has a side effect. A class that overrides `execute` counts as implementing `type`, `key`, and `hold_key`, so the constructor raises a configuration error unless he passes a `confirm` callable or turns those tools off with `configs`.